**Q: Won't trimming old tool results just wreck my prompt cache and cancel the savings?**

Timing decides that. With jagged pruning on the Claude API, bulky results build up and get dropped in one pass, so the message array stays byte-identical between prunes. The Claude Cookbook cost optimization example, published August 9, 2026, pruned tool results client-side only at claim boundaries and used `cache_control={"type": "ephemeral"}`. The run cost $1.2820, which was 29% cheaper than the unmanaged agent loop. After the prune, context fell from 149,429 to 14,446 tokens, and 13,237 prefix tokens were still read from cache.

On models with a preserved thinking check, this kind of history edit invalidates later thinking blocks and can get the request rejected. Use server-side edits there, or drop the affected thinking blocks.